Advisors, bankers and corporate development teams are the users for whom one Claude marketplace plugin says it was built. Its listing claims that it brings neither interruptions to workflow nor trade-offs in security, and that the enterprise security and permissioning transactions demand stand behind it. These statements are the listing's own, and the plugin is Datasite, which lets a mergers and acquisitions data room be managed from Claude.